**Q: For a deal paid in shares, the exchange ratio in the merger-model skill runs off the acquirer's current price. Correct?**

Correct. For stock deals, the merger-model skill in the investment-banking plugin of Anthropic's anthropics/financial-services repository tells Claude to use the acquirer's current share price for the exchange ratio, which is the number of acquirer shares given per target share. The same note adds a second instruction: note the dilution from the new shares. The acquirer's current share price is among the inputs gathered in Step 1, and the pro forma EPS (earnings per share) table has a row for pro forma shares.